How does a Go program let its Claude batch requests ask for as many as 300,000 output tokens? First, confirm that the model supports the higher cap, because neither Claude Opus 5.6 nor Claude Sonnet 5.6 does. Next, create the Message Batch (Messages API requests run asynchronously) on the beta service and name the `output-300k-2026-03-24` beta in the `Betas` field of `BetaMessageBatchNewParams`.

```go
batch, err := client.Beta.Messages.Batches.New(ctx, anthropic.BetaMessageBatchNewParams{
    Betas:    []anthropic.AnthropicBeta{"output-300k-2026-03-24"},
    Requests: requests,
})
if err != nil {
    log.Fatal(err)
}
```